# Glossary: dispatching work in a self-hosted Managed Agents environment

These terms apply to Claude Managed Agents environments created with `config.type: "self_hosted"`. The agent loop runs at Anthropic, and tools run on your own infrastructure. Names are given in their Python SDK form.

**Work item.** A unit of work on Anthropic's queue that your side claims and serves.

**In-process worker.** `EnvironmentWorker.run()`, which polls the queue and executes tools inside a single process.

**Orchestrator.** A thin program used when each session should have its own container. It only polls, and it starts a fresh container for every yielded `work` item.

**Entrypoint.** What the fresh container runs: either `ant beta:worker run` or `EnvironmentWorker(...).handle_item()`. A session that attaches memory stores needs the second one.

**Mid-level poller.** The orchestrator's supply of work items, `client.beta.environments.work.poller()`. It takes `environment_id`, `environment_key`, `drain`, `block_ms`, `reclaim_older_than_ms` and `auto_stop`.

**Environment key.** The credential given to the poller as `environment_key`. It stays with the orchestrator and is not forwarded into the containers, because it opens every session in the environment.

**`block_ms`.** A number from 1 to 999, or `None` for a non-blocking poll. A value of 1000 is outside the range.

**`drain`.** When set, polling finishes as soon as the queue holds no more work.

**`reclaim_older_than_ms`.** The recovery setting. It lets the poller claim again any item that is still leased to a worker that has died.

**`auto_stop`.** Posts a stop signal after the iterator exits. When the launched container owns the stop call, the value must be `False`.

Several of the terms appear together in a typical call:

```python
poller = client.beta.environments.work.poller(
    environment_id=environment_id,
    environment_key=environment_key,
    block_ms=None,
    reclaim_older_than_ms=2000,
    drain=True,
    auto_stop=False,
)
```